Olu builds two agents for a web agency. One runs maintenance commands and should have a very short list of abilities. The other is a general coding helper that should have everything Claude Code normally offers.

Both cases use the `tools` option of the TypeScript Agent SDK. An array of tool names suits the maintenance agent, and the preset object gives the helper Claude Code's default tools:

```typescript
// Maintenance agent
options: { tools: ["Bash"] }

// General helper
options: { tools: { type: "preset", preset: "claude_code" } }
```

Choosing tools is separate from adjusting how they work. For that, the `toolConfig` option takes a `ToolConfig` value that configures built-in tool behavior. Both options are undefined by default. If Olu also passes the `skills` option, an array given to `tools` should include `'Skill'`.